A saving of 20% came alongside an agent that stopped using a GitHub server entirely. On Claude Sonnet 5, on August 19, 2026, triage runs costing $0.70 each called the server's `issue_read` tool 3 or 4 times, while runs costing $0.56 made no call to any server tool. Scores matched at 17, 16, and 16 of 20 issues, and no tool search tool was present in the requests. The cheaper arm of Anthropic's measurement had deferred the toolset of the public GitHub MCP server, which was attached through the MCP connector.